Claude Desktop can ask users for consent before it applies settings from a bootstrap server, including connectors, helper scripts, inference endpoints, and sign-in addresses. By default, that depends on where the server's address came from. When a machine-wide device management profile sets `bootstrapUrl`, no prompt appears; otherwise the user is asked. One boolean, added in version 1.26832.0, changes this: turning it on skips the prompt, and setting it to `false` makes the prompt appear even on machine-wide managed devices. The key is `trustBootstrapDelivery`, which belongs in an MDM profile or the local configuration file.